An aquarium's visitor Q&A kiosk is backed by a Compute Engine VM that fetches its own Google token with a short hand-written URL carrying only the audience. Anthropic keeps rejecting the sign-in. On decoding the token, the developer sees a numeric ID but no account address anywhere.

This is the most common Google Cloud-side cause of a failed Workload Identity Federation (WIF) exchange with the Claude API: the identity token lacks the `email` claim, which the federation rule should match alongside `sub`. Adding `format=full` to the metadata server request makes the token include it:

```text
GET http://metadata.google.internal/computeMetadata/v1/instance/service-accounts/default/identity?audience=https://api.anthropic.com&format=full
Metadata-Flavor: Google
```

With the gcloud CLI, the equivalent is `gcloud auth print-identity-token --audiences="https://api.anthropic.com" --include-email`. Decode the new token, confirm that `email` matches the rule, and repeat the exchange at `POST /v1/oauth/token`.